**Can I just run `--version` on the two preinstalled Claude Desktop SSH programs as my first test?**

Make it your last test. Run neither the remote server nor Claude Code until the owners, modes and checksums under `/usr/libexec/claude-desktop-ssh` all match: every `stat` line shows `root:root` with mode `755` or `555` (stricter is fine on `/`, `/usr` or `/usr/libexec` if SSH users can enter), and both SHA-256 checksums equal those from the download.

After that, signed in to the Linux host as an SSH user in `sh`, with `HELPER` set to the SSH helper version and `CODE` to the Claude Code version, run:

```bash
P=/usr/libexec/claude-desktop-ssh
"${P:?}/srv/${HELPER:?}/server" --version
"${P:?}/ccd-cli/${CODE:?}" --version
```

The first command prints the version in `HELPER`, and the second prints the version in `CODE`.